The owner of a family bakery wants a stained picture of the original shopfront cleaned up so he can frame it behind the counter. The picture is in his MegaScenes library and he has added the Photo Restoration plugin from the Claude marketplace, but he is unsure what to type and what he will get back.

The description of `photo-restoration`, one of the plugin's two components, covers both questions. It says the component is for use whenever a person asks for a restored photo, or for things like "photo restoration", "restore old photos" or "repair damaged photo". Those phrases are offered as examples, so asking for a restored photo of the shopfront fits the stated use. As for the result, the description says the component delivers it as a finished file with Photo Restoration by MegaScenes.